**What `ant apply` does**

`ant apply` belongs to the Anthropic CLI. It takes agent and environment definitions for Claude Managed Agents (beta) that are kept as version-controlled files and syncs them.

```
ant apply
```

For most users this is the recommended way to define agents and environments. The command is not a separate system: the CLI drives the Managed Agents REST endpoints, the same underlying API that the SDKs drive.